A developer at a board-game publisher changed a value, redeployed the pods that expose playtest notes to Claude, and now sees them failing. Which log explains it depends on the new pod's status.

For a Claude Enterprise MCP tunnel on Helm, `Init:Error` or `Init:CrashLoopBackOff` points to the `check` container:

```bash
kubectl -n mcp-tunnel logs <pod> -c check
```

A certificate error there means checking the causes of `tls handshake failed`. For any other error, correct the value that it names and apply the change.

Plain `CrashLoopBackOff` calls for two logs, both with `--previous`:

```bash
kubectl -n mcp-tunnel logs <pod> -c tunnel-client --previous
kubectl -n mcp-tunnel logs <pod> -c mcp-proxy --previous
```

Correct the value that the error names, then apply the change. Act immediately, because the old pods serve only until they restart.